# Code review: paging through the Claude Enterprise per-user cost report

This Python loop reads `GET /v1/organizations/analytics/user_cost_report`, the legacy per-user cost endpoint for Claude Enterprise plans. `fetch` is the team's own helper, which sends the request using an API key with the `read:analytics` scope and returns the parsed JSON.

```python
params = {"starting_at": start, "limit": 100,
          "group_by[]": ["cost_type"], "exclude_deleted_users": "true"}
while True:
    resp = fetch(PATH, params)
    assert len(resp["data"]) <= 100
    rows.extend(resp["data"])
    if len(resp["data"]) < 100:
        break
    params["page"] = resp["next_page"]
```

**Comment 1: the assertion can fail on valid data.** Grouping by `cost_type` returns one row per cost component (tokens, web search, code execution), and those rows do not count toward `limit`. The same is true of `token_type`, which returns one row per token type, each with `cost_type: "tokens"`. Requesting both gives the per-token-type rows plus the web-search and code-execution rows. The dimensions `product`, `model`, `context_window`, `inference_geo` and `speed` behave differently and do count toward `limit`.

**Comment 2: a short page does not mean the end.** `exclude_deleted_users=true` drops rows for users marked `deleted: true`, so a page may hold fewer rows than `limit` while more pages remain. The flag defaults to false. Let `has_more` control the loop.

**Comment 3: the cursor handling is right.** `page` takes the opaque `next_page` value unchanged. A `limit` of 100 is inside the allowed 1–1000 (the default is 20). Since `order_by` and `order` are unset, users are ranked by `amount`, descending.

The revised loop:

```python
while True:
    resp = fetch(PATH, params)
    rows.extend(resp["data"])
    if not resp["has_more"]:
        break
    params["page"] = resp["next_page"]
```